Status 413, named Request Too Large and typed `request_too_large`, means that a Claude API request broke a size limit. Either the body is over the maximum size or the image data is too large. The error is not retryable, so the input has to shrink: truncate the conversation history, compress or resize the images, or split a large document into chunks. Exceeding a model's context window is handled separately, as a 400 `invalid_request_error` with the message `prompt is too long`.